**Once every customer has their own Claude OAuth token, can we retire the operator service account?**

Keep it. An app using per-customer access tokens in Linked billing (Claude Platform OAuth, beta) still sends three kinds of traffic as its operator service account:

1. Requests to endpoints the customer token doesn't cover. It works only on `/v1/messages`, `/v1/chat/completions`, `/v1/messages/count_tokens` and the Models endpoints.
2. Requests that you pay for yourself.
3. Requests that use billable code execution, which can't bill a customer.

Your routing logic therefore has to choose between the two credentials, using the customer's token only for supported requests that the customer pays for.